Finishing a course quickly doesn't put the completion badge at risk in Claude Academy, Anthropic's site for courses on AI and Claude. What counts is that the learner goes through the lessons and passes the quizzes; there is no minimum amount of time to put in. The number shown with a course, for example 4 hours, is only its listed duration, a planning estimate that a fast learner is free to beat.